To have a repository script run ahead of each Bash tool call in Claude Code, with the ability to stop that call, a team stores the script in the repo (here `.claude/hooks/block-rm.sh`) and registers it in the shared `.claude/settings.json`. The registration is a hook of type `command`, matched to the `Bash` tool and attached to the event called `PreToolUse`. Because the settings file is committed, everyone who clones the repository gets the same hook.

```json
{
  "hooks": {
    "PreToolUse": [
      {
        "matcher": "Bash",
        "hooks": [
          {
            "type": "command",
            "command": "\"${CLAUDE_PROJECT_DIR}\"/.claude/hooks/block-rm.sh"
          }
        ]
      }
    ]
  }
}
```